# Design note: a small client wrapper for reading Claude Tag Slack channels

**Goal.** Our admin tool needs one function that loads a Slack channel set up for Claude Tag, settings included. The Claude API provides this through Get Slack Channel, a beta endpoint in the organization group: `GET /v1/organizations/claude_tag/slack_channels/{id}`. One call covers one channel.

**Headers.** The endpoint accepts `anthropic-version`, a string, and `anthropic-beta`, an array of AnthropicBeta values. Both are marked optional. The wrapper will send the values from Anthropic's sample request: `2026-10-21` for the version and `experimental-claude-tag-2026-10-21` for the beta.

**Return value.** A successful call yields a `BetaClaudeTagSlackChannel` object. Its `settings` field means either "what the channel stores" or, with `include_inherited=true`, "what applies in the channel". The wrapper will expose that flag as an argument and keep it beside the result, so that later code knows which view it holds.

**Error handling.** Branching on HTTP status is not enough, because the four endpoint-specific errors all use 403. The wrapper will read `error.details.error_code` from the body and recognize these values:

| `error_code` | Status |
|---|---|
| `organization_level_scoped_api_key_required` | 403 |
| `compliance_configuration_restricted` | 403 |
| `claude_tag_writes_not_enabled` | 403 |
| `api_key_scope_missing` | 403 |

A fallback branch is also needed, since the general Claude API HTTP errors can come back from this method as from any other.